**Q: My impression is that with LLMs, finding vulnerabilities is no longer the slow part, and dealing with them is. Does Anthropic see it that way?**

That matches Anthropic's stated view. The primary takeaway in its guide "Using LLMs to secure source code," dated May 27, 2026, reads: "discovery is now straightforward to parallelize, and the bottleneck has shifted to verification, triage, and patching." Anthropic drew this conclusion from working with security teams to find and fix vulnerabilities in their own code and in open source software. The three constrained stages all come after discovery. Verification independently confirms which findings are actually exploitable, triage deduplicates findings and ranks them by severity and priority, and patching applies the fix, confirms the vulnerability is nullified and searches for variants.